`Anthropic(api_key=...)` and plain `Anthropic()` are the explicit and implicit ways to give the Claude Python SDK client a Developer API key.

```python
# Implicit: reads ANTHROPIC_API_KEY
client = Anthropic()

# Explicit: a key loaded from a secrets manager
client = Anthropic(api_key=key_from_your_secrets_manager)
```

The first form relies on the `ANTHROPIC_API_KEY` environment variable, and the second takes a value that your code has fetched. In both cases the key stays out of source control, client-side code and prompts.